# Message Threads on the Claude Messages API

The Claude Messages API is normally used statelessly: each request carries the entire conversation. A message thread, a beta feature, changes that for a short time. The server holds the conversation, and later requests carry only the messages that are new. No separate endpoint is involved. A request to the ordinary `POST /v1/messages` gains one field, `thread`, and the response is the usual message.

The field has two forms. A create request is the first request of the conversation, with its full `messages`, `system` and `tools`, plus `"thread": {"type": "create"}`. The API stores that conversation together with Claude's reply and files it under the response `id`. A continue request names that `id` in `"thread": {"type": "continue", "previous_message_id": "<previous response id>"}` and contains only the messages written since that response.

Threads are append-only, so they form a single chain. Every response `id` can be continued exactly once, which means the only valid place to add to the conversation is the latest response.

Storage is best-effort and brief. A thread expires 5 minutes after its last request, and that clock starts over whenever the API stores another response. The API deletes the thread no more than 1 hour after its last use.

The word "thread" also appears in Managed Agents, where a session thread lives inside a Managed Agents session and has endpoints of its own. The two features are unrelated. Message threads exist only on the Messages API, and no API lists, reads or deletes one.